**For my plugin eval prompt I was going to write "use the commit-message skill on this change" so it definitely fires. That's the right idea, isn't it?**

Leave the skill's name out. In a Claude Code plugin eval case (v2.1.269 or later), the body of `prompt.md` is the message Claude receives in each run. It should be a request that one of your plugin's skills ought to handle, worded as a user would type it.

For a skill that drafts commit messages, `prompt.md` could be:

```markdown
---
max_turns: 10
allowed_tools: [Read, Glob, Grep, Skill]
---

Write me a commit message for this change: I renamed getUser to fetchUser and updated the three call sites.
```

A `tool_used` grader can then check whether Claude invoked the skill on that natural phrasing.